The `k12-lesson-plan-creation` skill's `rendering/claude-artifact.md`, in Anthropic's anthropics/k12-teacher-skills repository, asks Claude for classroom handouts that are "warm, visual, generous, and instantly clear about what to do first." It calls for big, friendly type for young readers, a place of honor for the rule or big idea, open room to write, and a home-language gloss beside key words when the teacher named a language. Color, illustration, picture cues and emoji are welcome. The file explains that the Design type's "never emoji" rule is about icons in polished design work.